**Seeing the JSON that wouldn't map to a Java class**

Diagnosing why Claude's reply failed to become a Java object is easier with the reply in view, and the Claude Java SDK supplies it: the JSON response is part of the error message. Anything sensitive in that response is therefore in the message as well, so redact those details or keep the message out of logs when the JSON might hold such information. Failures of this kind in structured outputs are called conversion errors, since they occur while converting a JSON response to a class instance.